**Making tool inputs match your schema**

*How do I get Claude's arguments to conform to my tool's schema?*

Turn on strict tool use, the Claude API feature that makes Claude's tool calls follow the schema you wrote. You enable it by putting `strict: true` in the definition of each custom tool that needs it, alongside `name`, `description` and `input_schema`. In a Python tool definition the key is written like this, with the remaining fields left out:

```python
{
    "name": "get_weather",
    "strict": True,
    # description and input_schema go here
}
```

The flag lives in the tool definition. It is separate from `tool_choice`, the request parameter for requiring a tool call.